"Ground truth not reachable" is a health check for evals of Claude API applications. Ground truth means the expected answers that the grader scores against, and the check requires that the model under test has no route to them. Five places need inspection: files in the sandbox, any checked-out repository, leftover commit history, a grader prompt visible to the model, and the open web when the model has search. The protection has to come from how the eval is built. A prompt instruction such as "don't look" does not count as a defence.